**Q: My manager figures that after launch we can leave our Claude-based menu assistant alone, since its limits passed testing. I'm less sure. Who's right?**

You are. Monitoring is one of the guardrails that keep a non-promptable offering on Claude Platform working, where non-promptable depends on limits that your product enforces on what end customers can send or see.

Monitoring has two parts. Watch for replies from Claude that go past the limit, such as the menu assistant answering something outside its task. Also act on people who repeatedly try to get around the limit by throttling or blocking them.

If monitoring reveals a gap, fix it. A gap that can't be fixed promptly means treating the offering as promptable.